After updating to a newer protocol schema, a QA engineer named Diego sees struck-through type names in his editor and worries that his server's messages to existing clients have changed. The types, such as `ListRootsRequest` and `CreateMessageRequest`, belong to Roots and Sampling in the Model Context Protocol (MCP).

The markings come from the `@deprecated` JSDoc annotations that SEP-2577, created on 2026-04-14, added for Roots, Sampling and Logging. According to that proposal, the deprecation period brings no backward compatibility issues. All deprecated features continue to work identically, and no wire-level changes are introduced. No types, interfaces or union members are removed, and capability negotiation stays unchanged. Diego's existing integration tests for these messages should pass as before during the deprecation period. The annotations tell him to plan for eventual removal, which may come in later versions.